Guests at Priya's family-run hotel reach her in every possible way: some message on Instagram, some on WhatsApp, some email, and older regulars phone. She wants a single automated helper on all of those, with a way to pass a tricky booking to a person on her staff.

Chatbase's listing in the Claude marketplace says its AI agents run as live chat on a website, WhatsApp, Instagram, Messenger, Slack and email, and as AI voice agents on the phone. For the handover to a person, which the listing calls human handoff, Chatbase names three routes: its own Chatbase help desk, HubSpot or Salesforce. Priya's written channels and her phone line are all on that list. Chatbase also offers an official MCP server and Claude connector, through which Claude can review those conversations and calls in her workspace.